A technical writer follows Model Context Protocol (MCP) discussions without holding any project role. He has noticed that newcomers feel unheard when decisions are made, and he wants the project's Core Maintainers to know. His only idea so far is to message individual maintainers one at a time.

The MCP Governance Working Group offers a voice channel for this. It surfaces concerns from both contributors and observers to Core Maintainers, so he does not need to be a contributor. He can post in `#governance-wg` or bring the concern to the group's monthly working session. If it needs Core Maintainer attention, the group's Lead carries it to the monthly Core Maintainer plus WG/IG leads meeting, which includes the leads of Working Groups and Interest Groups. The channel is advisory and non-binding: the group surfaces the concern, and doing so does not bind the Core Maintainers to an outcome.